The `resources` parameter of `client.beta.sessions.create()` mounts an uploaded file into a Claude Managed Agents session. Each file entry has `type: 'file'`, a `file_id` taken from an earlier upload, and a `mount_path`, which must be an absolute path. In the TypeScript SDK's beta API, the upload comes first so that its ID is available:

```ts
const uploaded = await client.beta.files.upload({ file })
const session = await client.beta.sessions.create({
  /* ... */
  resources: [{ type: 'file', file_id: uploaded.id, mount_path: '/data.csv' }],
})
```